**True or false: six claims about Claude's Message Batches API**

The Message Batches API takes Messages API requests and runs them asynchronously. Decide whether each claim holds before reading the answer.

**1. Batching gives a discount on only some of the tokens.**
False. The 50% reduction from standard prices covers all token usage.

**2. A feature that must answer within a minute is a good fit for a batch.**
False. Most batches complete within 1 hour, and the maximum is 24 hours, so batches suit work that can wait.

**3. Requests that include images have to be sent outside a batch.**
False. Vision works in batch requests, as do tools, prompt caching and most other Messages API features.

**4. Since tools are supported, every tool pattern is allowed.**
False. Async tools are the exception. A batch request can't use the wait tool, and it can't carry `status` on a `tool_result`.

**5. Some Messages API settings have to be removed before a request joins a batch.**
True. `stream`, `speed` and `fallbacks` can't be set on a batch request, and `max_tokens: 0` is also ruled out.

**6. A batch of 60,000 requests always fits, and its results are kept for 29 days after it finishes.**
False on both counts. A batch may hold up to 100,000 requests or 256 MB, so 60,000 large requests can run past the size limit while staying under the count. The 29-day availability window is measured from the batch's creation, not from its completion.